Trimming old turns, editing an earlier message, or rebuilding assistant turns and `tool_result` blocks in a different serialization changes the prefix that prompt caching on the Claude API depends on. A cached conversation should only grow at the end, with assistant `content` and tool results returned exactly as they were. If the model, system prompt and tools are unchanged and the history is what differs, cache diagnostics gives the miss reason type `messages_changed`.